An engineer at a magazine publisher is planning what her fact-checking agent should have within reach: remembered notes, an archive folder, a style sheet and a directory already present in the sandbox. With Claude Managed Agents on Amazon Bedrock, all of these go in the optional `resources` array of the beta Create Session request (`POST /anthropic/v1/sessions`), which lists resources for the session's sandbox, where its built-in tools run.

Four entry types exist. A `memory_store` entry attaches a memory store, `s3_mount` mounts an S3 folder, `s3_object` copies in one S3 file, and `sandbox_path` names a folder or file that the sandbox already holds. Two limits apply: at most 8 `memory_store` entries, and at most 20 entries of the other three types counted together. Twelve mounts plus eight objects would therefore leave no room for a `sandbox_path`. Sending null is treated as leaving the array out.